Mira maintains a travel dashboard that calls a weather tool on a Model Context Protocol (MCP) server written in Rust. To get the severity of each alert, her code splits the tool's text reply on line breaks and looks for "Severity:". Any change to the wording breaks it.

The MCP weather server tutorial for Rust, built on the `rmcp` crate, addresses this with structured content. Every tool returns machine-readable JSON beside its human-readable text. The developer writes Rust types that describe the JSON:

```rust
#[derive(Debug, Serialize, JsonSchema)]
pub struct Alert {
    event: String,
    area: String,
    severity: String,
    description: String,
    instructions: String,
}
```

Once the server defines a type like `Alert` for each tool's output, Mira's dashboard can read the `severity` field directly, and the readable text still arrives in the same result. The `rmcp` crate requires Rust 1.88 or higher.